A developer deploys the same Python invoice-sorting container to several AWS regions. To make each copy call Claude in the right place, she maintains a separate source branch per region with the region name hard-coded.

SDK clients for Claude in Amazon Bedrock (`bedrock-mantle`) can take the region from the environment, so the branches are unnecessary. There are two ways to set it: pass the region when creating the client, or set the `AWS_REGION` environment variable. Her current code takes the first route:

```python
from anthropic import AnthropicBedrockMantle

client = AnthropicBedrockMantle(aws_region="us-east-1")
```

She can drop the `aws_region` argument and set the variable in each deployment instead:

```bash
export AWS_REGION=us-east-1
```

When no region is passed and `AWS_REGION` is unset, every SDK except Java tries `AWS_DEFAULT_REGION`. Java differs: it reads the environment only through `BedrockMantleBackend.fromEnv()`.